**`client.organization.serviceAccounts.workspaces` (Anthropic TypeScript SDK)**

`client.organization.serviceAccounts.workspaces` handles a service account's workspace memberships in the Anthropic TypeScript SDK. The `list` method calls GET /v1/organizations/service_accounts/{service_account_id}/workspaces and returns `ServiceAccountWorkspaceMembersPageCursor`. The `add` method posts to the same path and returns `ServiceAccountWorkspaceMember`. These two take the service account ID first. For `remove`, the first argument is the workspace ID; it calls DELETE /v1/organizations/service_accounts/{service_account_id}/workspaces/{workspace_id} and returns `WorkspaceRemoveResponse`.

```
client.organization.serviceAccounts.workspaces.list(serviceAccountID, { ...params }) -> ServiceAccountWorkspaceMembersPageCursor
client.organization.serviceAccounts.workspaces.add(serviceAccountID, { ...params }) -> ServiceAccountWorkspaceMember
client.organization.serviceAccounts.workspaces.remove(workspaceID, { ...params }) -> WorkspaceRemoveResponse
```